A data engineer at a market research firm submitted a large set of focus-group recordings stored in S3 for transcription. The jobs were accepted and have sat in the queue ever since, and no notification has arrived.

For Zoom Scribe batch jobs that queue but never complete, the Scribe runbook in the partner-built Zoom plugin for Claude points to storage auth, URI or webhook issues. Its storage and webhook checks cover four inputs. In fast mode, used for one short file, the file URL or upload path must resolve. Batch input and output URIs must be valid. AWS or pre-signed access must be set correctly for S3 mode. The webhook URL must be public HTTPS if notifications are expected. She is using batch mode, so she checks the last three: her URIs, her S3 access and her webhook address.